When one agent writes features, another writes tests and a third reviews code, each handoff loses context, in Anthropic's experience. To avoid that, Anthropic advises: "Group work by what context it requires, not by what kind of work it is." A team thinking about multiple coordinated agents should confirm that its division of labor follows this rule before proceeding. It is the second item, on context-based decomposition, in the checklist at the end of "Building multi-agent systems: When and how to use them," published January 23, 2026.